A finished background task won't leave Mei's list, because git failed to remove its working folder, and every retry is refused.

Claude Code v2.1.268 added a way out. When git or a `WorktreeRemove` hook couldn't remove a background session's worktree, deleting the session again removed the directory anyway. Mei can repeat the delete in agent view (the research-preview screen opened with `claude agents`) or run:

```bash
claude rm <id> --force-remove-worktree <worktree-id>
```

In v2.1.268 this covered only a linked git worktree under the repository's `.claude/worktrees/` with no uncommitted changes to tracked files, no nested repository inside it, and no other session's record naming it. Version 2.1.274 relaxed one case: a checked-out submodule that Claude Code verified had no uncommitted changes to tracked files stopped blocking the offer. Before v2.1.268, the second delete was refused just like the first.